**How to set up an unattended latency run on a Claude API project**

`/claude-api latency-optimize` can work while you are away. It asks no questions in that case and records its assumptions in the report, so the request itself has to carry your limits.

1. **Name a budget.** Timing a change sends billed requests to the Claude API. The amount you state authorizes spending up to that figure and no further. If you state none, you return to the unbilled work, such as the profile, options and drafted patches, with the paid measurement prepared as one step for your approval.

2. **Name a time.** "I'm out for two hours" is treated as a limit alongside the money.

3. **Decide separately what a task may cost.** A measuring budget and a per-task cost limit are different things. If you neither give a per-task limit nor say that speed is worth any price, the run assumes no extra cost per task.

4. **Check for an eval.** An eval is the project's test of output quality. With one, the run performs a measured search trimmed to your budget. A small budget buys directions with rough sizes, and the report says so. With a budget but no eval, the money goes to timing the changes most likely to matter, plus the cheapest quality check available: old and new outputs placed side by side for a sample of real inputs. Those results are reported as directions and labeled "quality not checked".

A complete request reads:

```
/claude-api latency-optimize find what you can, I'm out for two hours, keep it under fifty dollars
```

Before starting, the run briefly states its plan and which credential variable and base URL it will use.